An agricultural forecasting company sells its crop-planning assistant to farm cooperatives, and each cooperative wants it hosted with a different cloud vendor. The assistant gives Claude a fixed token allowance for reasoning through planting schedules. Before signing contracts, the lead engineer needs to know where that setting is offered.

The setting is extended thinking, configured with `budget_tokens`. Its status is stable on each of these platforms:

- Claude API
- Amazon Bedrock, including bedrock-runtime
- Claude Platform on AWS
- Claude Models on Google Cloud, both Anthropic managed and Google managed
- Microsoft Foundry

The model still matters. Extended thinking is supported on `claude-mythos-preview`, `claude-haiku-4-5-20251001`, `claude-opus-4-6`, `claude-sonnet-4-6` and `claude-opus-4-5-20251101`. It is also a deprecated setting for earlier models, for use where adaptive thinking isn't available, so the engineer should plan to move these requests to adaptive thinking and effort.